Diego runs a small agency and has written a Claude Code plugin skill for setting up client projects. He is unsure how to word the one-line summary at the top, and since that line determines when Claude uses the skill, he wants it right.

That line is the `description` field in the SKILL.md frontmatter. Plugin-dev's skill-development skill sets four checks for it. It must be in third person, beginning along the lines of "This skill should be used when...". It must contain specific trigger phrases, meaning words users would actually say. It must list concrete scenarios such as "create X" or "configure Y". And it must not be vague or generic.

The pattern looks like this:

```yaml
description: This skill should be used when the user asks to "create X", "configure Y"...
```

Diego replaces X and Y with the requests his staff really type.